**Designing a warehouse load for project spend. Can I write each month once and mark it immutable?**

Keep the copy, but don't treat it as the last word. A past month's total for a project or project tag value in the Usage and Cost Analytics API can still change, and there is no fixed date on which it becomes final. Rows that sum correctly to the month's total don't prove that the figures have settled either. Store every month's report when you pull it, then request that same month again later and compare the new rows with the stored ones to find changes. This applies to the beta reports by project and project tag, which Claude Enterprise organizations with access to project tags can run.